# A planning conversation about Google Cloud and older Claude models

Two engineers at a company approved to offer Enterprise Frontier Safeguards (EFS) met to plan a Google Cloud deployment. EFS for customer traffic, in beta on the Messages API, gives eligible customers supported models with safety data in a bucket held by the company or the customer.

**Priya:** Our search feature uses Claude Opus 4.6. Can customers get it under EFS on Google Cloud?

**Tomás:** That depends on who manages the offering. Claude Models on Google Cloud (Anthropic managed) has the same 16 models as the Claude API. The Google managed offering has three.

**Priya:** Is Opus 4.6 among the 16?

**Tomás:** It is, along with Claude Opus 4.8, 4.7 and 4.5. Claude Sonnet 4.6 and Claude Haiku 4.5 complete the 4.x part of the list.

**Priya:** What are the three on the Google managed side?

**Tomás:** Claude Fable 5.2, Claude Fable 5.1 and Claude Fable 5. You won't find Opus, Sonnet or Haiku there in any version.

**Priya:** Would Amazon Bedrock give us Opus?

**Tomás:** Not on bedrock-runtime, where those three families are missing from the EFS list too. Specific Opus, Sonnet and Haiku models are named only for the Claude API and the Anthropic managed offering. Claude Platform on AWS says "All models".

**Priya:** Suppose we move search to Claude Fable 5.2 and choose Google managed. Where do we begin?

**Tomás:** With the Google Cloud setup steps for platforms. That offering has its own steps, which we'd follow in place of the Claude Platform ones.